**Q: Can people log in to my app using their Claude account? And would I end up handling their Claude password?**

Yes to the first question, no to the second. Sign in with Claude, currently in beta, lets Claude users sign up for or sign in to your application with their Claude account. They can start in two places: from your connector inside Claude, or from your own app or website.

What reaches you is the name and email address that the user approves sharing. Their Claude credentials never come to your application, so there is no Claude password for you to receive or store.